The "~90% cheaper" figure attached to Claude API prompt caching is a rough guide with a narrow scope. It describes repeat requests, since the first request is billed at full cost, and it applies to the cached portion of a request and to nothing else in it. The price of a cache read, meaning the reuse of cached content by a later request, also differs by model. No single percentage is correct for every model, so a budget should use the cache read price of the model being called.